The bufo character pack in Anthropic's claude-desktop-buddy repository gives its idle state nine variants. Idle is one of the seven states that the pack's manifest maps GIFs to. With nine variants available, the desk pet's home screen rotates through different blinks and glances from the frog instead of looping one clip.